**Questions and answers: agreements and programs that affect EFS for an internal organization**

Enterprise Frontier Safeguards (EFS) is in beta. A company that offers EFS to its customers can also get it for its internal organization, the separate organization for its staff's use of Claude. Existing agreements and planned applications can change what is possible.

*Does a Business Associate Agreement (BAA) let an organization that processes protected health information (PHI) get EFS by accepting the terms?*
No. On Claude Platform, accepting the terms opens EFS only to organizations that don't process PHI, and a BAA with Anthropic makes no difference to that.

*Is EFS offered on Amazon Bedrock or Google Cloud to a company with a BAA?*
Not currently. With a BAA, EFS is unavailable on Amazon Bedrock and on Claude Models on Google Cloud (Google managed).

*What should a company do if it has a BAA and also Legacy Zero Data Retention (ZDR)?*
It should use EFS in a new organization. It should not confirm that the current organization is free of PHI, and that applies to both channels: the Verification Portal and the account team.

*Can linking affect an application to the Cyber Verification Program?*
Yes. Linking the internal organization to the organization that carries customers' traffic can rule out some access levels in that program. The link can't be undone, so a company planning to apply should raise the question with its Anthropic account team first.